Hamza Kamau looks after a shared development setup and wants every new Claude Code session to open on a particular model. He also wants colleagues to be free to switch, and for their choice to stick after they quit and come back.

Claude Code 2.1.236 added the environment variable `ANTHROPIC_DEFAULT_MODEL` for this case. It sets the model that new sessions start on. If someone then picks a different model with the `/model` command, that pick overrides the variable and persists across restarts.

The changelog draws the contrast with `ANTHROPIC_MODEL`, which does not behave this way. Hamza sets `ANTHROPIC_DEFAULT_MODEL` to the model he wants as the starting point and leaves `/model` available for anyone who prefers another.